**My polling loop waits for 'succeeded' and never exits**

*Probably a beginner mistake. I poll my Claude Message Batch from PHP and break out when `processingStatus` equals `'succeeded'`. The script just keeps going. What did I mix up?*

You combined two different fields. In the Claude PHP SDK, the batch as a whole has `processingStatus`, and the value to wait for is `'ended'`. The value `'succeeded'` belongs to `$entry->result->type`, which describes the outcome of one request and can also be `'errored'`, `'canceled'` or `'expired'`.

```php
// Batch level: overall progress
$done = $client->messages->batches->retrieve($batch->id)->processingStatus === 'ended';

// Entry level: one request's outcome (read after the batch has ended)
foreach ($client->messages->batches->resultsStream($batch->id) as $entry) {
    $ok = $entry->result->type === 'succeeded';
}
```

Change your loop condition to `'ended'`, then look at each entry's type.